Before planning a deployment of self-hosted Claude Managed Agents, find out whether a Claude Console organization that you belong to has already been given access. If one has, what remains is signing in to the Claude Console and switching to that organization. If none has, send an access request through your Anthropic account team.